A garden center chain's developer has to fill in a record for an event that never arrived, and wonders where its values should come from and whether they stay frozen.

This is a row 10 placeholder in the daily Security posture check for the Claude Compliance API: the Security posture endpoint shows an attestation, but the stored Activity Feed activities lack a match. Build the placeholder from the control's entry in the response, and mark it as having no activity. Its values do not freeze: on each run that shows the attestation, update its `status` and `state`.

When you look the control up in the check's decision table, read the placeholder as an `attested` activity at that `attested_at`, with the value that pairs with its `status`, if any. While the attestation is in effect, `attested_completed` pairs with `completed`, and `attested_accepted_risk` and `failed_check_accepted_risk` pair with `accepted_risk`.